**Curative's agents on Claude**

Curative is building a national provider network with agents that run on Claude. According to the Claude Resources page, Curative's deal-making agent negotiates more than 2,000 provider contracts a week. The page lists the story, titled "How Curative is building a national provider network with agents on Claude," under both its Startups heading and its Healthcare & life sciences heading.